**Q: I keep seeing "progressive disclosure" in agent design discussions. What does it mean, and why would it reduce the need for subagents?**

With progressive disclosure, the agent sees only short descriptions of its skills and tools, and each is fully loaded when needed. Context is disclosed through skills, and tools are disclosed through tool search. In "Building agents: When to fold subagents into your main agent loop" (October 22, 2026), Anthropic calls the orchestrator-subagent design a reasonable way to coordinate specialists across teams, but says progressive disclosure can often be more effective. The technique prevents context bloat, because a single agent can handle a wide variety of tasks without all of its context sitting in one long system prompt. According to Anthropic, that removes the main reason teams previously split work across subagents.